**Q: My Agent SDK app shows no startup message about `CLAUDE_CODE_EVEN_MORE_DANGEROUSLY_SKIP_PERMISSIONS`, so the dangerous-delete prompt must still be on, yes?**

Don't assume that. An Agent SDK app that doesn't pass the `stderr` option never sees Claude Code's startup line, and critical-path `rm` and `rmdir` commands can still run with no prompt in `bypassPermissions` mode. Pass `stderr` to read the real status.

Outside that case, a missing line calls for three checks: the variable is set in the environment that launches Claude Code, the session is able to enter `bypassPermissions` mode, and `claude` isn't running inside another session. Some sessions also start without the variable. It requires Claude Code v2.1.311 or later and is only for isolated environments you can afford to lose.